**Q: I came across HealthEx in the Claude marketplace. Am I right that it's the thing that lets Claude work with my own health records?**

Yes, that is what HealthEx is for. It is a plugin listed in the Claude marketplace, and it connects Claude to a user's health records. The listing's tagline is "Connect your health records for personalized insights," and it offers an "Add to Claude" button for setting it up.

According to the listing, the connection enables personalized insights and proactive health management, and it does so through secure data access. Those benefits and the description of the access as secure are the listing's own claims about the plugin.